**Batch jobs and managed agents can't be charged to your customer**

A product built on Message Batches or Claude Managed Agents can't charge that usage to a customer's Claude organization. Customer billing is available for calls to `/v1/chat/completions`, the OpenAI SDK compatibility endpoint, and for calls to `/v1/messages`, the Messages API, as long as the request doesn't use billable code execution. These are the endpoint limits of Linked billing, a Claude Platform OAuth feature in beta. Anthropic support takes requests from developers who want a further endpoint covered.